A recipe app lets its meal planning agent keep chatting while it checks grocery stock through slow tools. After the switch, the developer notices more input tokens per request and more model requests per conversation, even though the prompts haven't changed.

Both increases fit how async tools work in Claude Managed Agents (beta, header `managed-agents-2026-04-01`). The setting lets the agent run tool calls from short scripts while it continues other work. To do this, the agent uses two tools that the server provides: one starts scripts and the other waits. The definitions of both count toward the input tokens of each model request.

Script output is the second source of cost. Each time a script gives output, the agent can read it in a new model request. To limit the cost, the developer can set a session budget in the request that creates the session, since one can't be added later.